Pasting thousands of rows into a chat message is how a youth football league's developer currently feeds match results to an agent that computes standings. The developer would rather hand over `data.csv` as a file.

Claude Managed Agents supports input files, and in the Python SDK (beta namespace) supplying one is a two-step job. First the file is opened in binary mode and uploaded with `client.beta.files.upload`. Then it is mounted, meaning placed at a path for the session, by listing it in `resources` at the moment the session is created.

```python
with open("data.csv", "rb") as f:
    file = client.beta.files.upload(file=f)

session = client.beta.sessions.create(
    agent={"type": "agent", "id": agent.id, "version": agent.version},
    environment_id=environment.id,
    async_tools={"type": "enabled"},
    resources=[{"type": "file", "file_id": file.id, "mount_path": "/data.csv"}],
)
```

The upload comes first because the `resources` entry needs `file.id`. The `agent` and `environment` objects already exist from setup.